`MEDIA_CONTENT_TYPE` is the Zoom RTMS enum for content types, documented in the RTMS data types reference of the Zoom plugin for Claude in anthropics/knowledge-work-plugins. It has six values, and 0 is the default:

```
0  UNDEFINED
1  RTP
2  RAW_AUDIO
3  RAW_VIDEO
4  FILE_STREAM
5  TEXT
```

`RTP` covers real-time audio/video, `RAW_AUDIO` and `RAW_VIDEO` carry raw audio and raw video data, `FILE_STREAM` is a file stream, and `TEXT` is used for transcript and chat.